**Q: We get a lot of "why was I charged this?" emails. What does the billing prompt in Anthropic's cookbook routing demo actually tell the model to do?**

The `"billing"` prompt belongs to the Python routing example in the Claude Cookbook recipe "Basic workflows" (December 19, 2024), where each support ticket goes to a team-specific prompt. It casts the model as a billing support specialist. After opening with "Billing Support Response:", the model is told to acknowledge the specific billing issue first, explain any charges or discrepancies clearly, and list concrete next steps with a timeline. The reply ends with payment options, but only if they are relevant. The tone line reads "Keep responses professional but friendly." Treat the prompt as a starting point, since the recipe is a sample implementation and not production code.